Restricting the outbound connections (egress) of the tunnel pods in a Helm install of the Claude Enterprise MCP tunnel stack requires two things. One is a network plugin that enforces NetworkPolicy, since without enforcement the chart's policy has no effect. The other is a chart value in `values.yaml` that switches the policy on, `networkPolicy.egress.enabled: true`.

```yaml
networkPolicy:
  egress:
    enabled: true
```